**Q: Finance wants Requester Pays on all our Cloud Storage buckets. Does that include the one connected to Claude?**

Exclude that bucket. Requester Pays is one of five Google Cloud Storage features that must stay off on a bucket used for customer-owned storage in Enterprise Frontier Safeguards (beta), where Sealed Safety Data is kept in your own cloud account. The five are:

* Soft delete
* A retention policy
* Object retention
* A default hold
* Requester Pays

Turning on any of them changes what the setup file, `customer-bucket-setup-gcs.tf`, created. Such a change can lose data or end Anthropic's access to the bucket, so give this bucket an exemption from any company-wide rollout of these settings.